A weather-briefing service runs on bare-metal hosts. Its developer copied an access rule from a colleague's Kubernetes project, and the pattern in it looks nothing like her own service's identity name.

SPIFFE ID paths are defined by the operator. In Workload Identity Federation for the Claude API, the federation rule's `subject_prefix`, which is matched against the workload's SPIFFE ID, should therefore follow the scheme her own registration entries use. Two schemes are common:

- `spiffe://<trust-domain>/ns/<namespace>/sa/<service-account>` is the default emitted by the `ClusterSPIFFEID` resource in spire-controller-manager.
- `spiffe://<trust-domain>/host/<hostname>/<service>` is used for VM and bare-metal workloads.

Her entries follow the second form, so the rule's `match` block becomes:

```json
{
  "subject_prefix": "spiffe://prod.example.com/host/wx-01/briefing",
  "audience": "https://api.anthropic.com"
}
```

Anthropic matches `subject_prefix` as opaque text, either as an exact value or as a prefix with a trailing `*`.